**One workspace per workload**

Separate Claude workspaces are how Claude Managed Agents (beta) workloads with different trust levels are kept apart. Each workload should be limited to a single workspace, since access to several lets it act in any of them. The first choice for enforcing this is a Workload Identity Federation rule enabled only in that workspace. Where you cannot use one, fall back to an API key scoped to that workspace.